**Correctable errors and permanent outcomes in CMEK setup**

Setting up customer-managed encryption keys (CMEK) on Claude Platform on AWS involves two systems. The AWS KMS key is created in AWS, through the KMS console or the AWS CLI, and its ARN is given to whoever works in Claude. That person signs in to the Claude Console through AWS, adds the key and attaches it to a workspace.

The key policy, a JSON document that controls access to the key, is written on the AWS side but tested on the Claude side. At attach time the platform makes a single encrypt call and a single decrypt call against the key. A flaw in the policy appears at that moment, possibly as a KMS access error. A key policy can be edited in AWS.

The attachment is different. A workspace that has a key keeps that key: it can be neither removed nor replaced. The data it protects depends on the key's continued existence, and Anthropic can't recover that data if the key is deleted.

The Console places a confirmation in front of this step. After selecting the key for a workspace, the admin clicks **Save**, selects a checkbox confirming they have read the CMEK documentation, and clicks **Confirm**.

Two signals follow. The Console displays **Workspace settings updated.** CloudTrail records calls to the key once the key takes effect.

| Situation | Consequence |
| --- | --- |
| Key policy problem | Shows up during the attach check |
| Wrong key attached | Can't be removed or replaced |
| Attached key deleted | Anthropic can't recover the protected data |